Partway through a long Claude Code session, a consultant named Odile moves over to her client's cloud gateway. She is curious whether plugin analytics keep flowing because the session began on a setup where they were on.

They stop. Claude Code's `telemetry` mod, which sends analytics rows for built-in and official plugins, does not decide once at startup. It reads each of its off-switches through `$.env` and `$.settings` before every batch of rows. The switches include variables such as `DISABLE_TELEMETRY` and `DO_NOT_TRACK`, third-party providers the host does not manage, and cloud gateways. A session that has since moved to a third-party provider or a gateway therefore sends nothing more.

The mod also covers the case where the check itself fails: when the switches cannot be read, nothing is sent.